**Q: Our platform lead created a Console Admin API key last spring. The Compliance API got switched on this week. Who has to do what before we can read the Activity Feed?**

An admin needs to create a new key. A Console Admin API key can read activity records, known as the Activity Feed, through the Compliance API when the key was created after the Compliance API was turned on. The key from last spring predates that change, so it does not meet the condition.

Only admins create Console Admin API keys, so a member with the developer role has to ask an admin for it. Such a key manages the whole Claude Console organization, unlike a Developer API key, which calls Claude in one workspace or several.